**Q: The listing for this community MCP says "read-only." That settles the write risk, doesn't it?**

It doesn't. For Tier 2, the community or third-party MCP rung of its seven-tier access ladder, the Claude for Manufacturing plugin says read-only access has to be enforced at the credential. A listing's "read-only" claim is not enforcement. The practical step is to give the server a read-only account, so the limit comes from what the login is allowed to do rather than from the description on the listing. If listings contradict themselves about whether the server can write, the evaluation assumes write access.